**The `compaction` block: two ways to continue**

A `compaction` block is the summary that the Claude API writes when threshold compaction (beta header `compact-2026-01-12`) reaches its token trigger. A conversation can proceed from it in two ways. In the first, it continues from the summary alone: the application appends the response and carries on. In the second, recent turns are kept word for word: the application pauses after compaction and reinserts those turns after the block, so the next request contains the summary followed by the latest messages.